**How to run m5-onboard's `onboard.py` from Claude Code**

These steps follow the instructions that the m5-onboard skill, part of the cwc-makers plugin, gives Claude for provisioning a fresh or unknown M5Stack device.

**1. Work from the right directory.** The plugin carries the skill for reference only. The scripts and the `buddy/` app bundle are in a local clone of https://github.com/moremas/build-with-claude, created by `/maker-setup`. Run every `scripts/*.py` command inside that clone's `onboard/` directory so that `--apps buddy` finds the sibling `buddy/device/` payload.

**2. Call the orchestrator.** `onboard.py` runs detect, identify, flash and install apps in order. It also waits for reboots, captures the MAC and reports progress. Call it directly unless the user wants a partial run.

**3. Launch it in the background.** Claude Code's Bash tool returns no output until a command exits. This command takes 2–3 minutes, and in the foreground that silence looks like a hang before the button prompt reaches the user. Set `run_in_background: true` and `tee` the output to a log:

```
python3 scripts/onboard.py --apps buddy 2>&1 | tee /tmp/m5-onboard.log
```

Adding `2>&1` alone does not solve the problem, which is one of streaming and not of redirection.

**4. Watch the log.** Use the Monitor tool, or periodic `tail` via Read, to surface progress and prompts.

**5. Stop for physical steps.** When the log shows `Enter download mode`, or the script appears to wait at the FLASH stage, stop and relay the download-mode button steps to the user. Until the user confirms that the screen is dark, do not move on, retry the script or attempt a software workaround. Treat any later `Manual reset` prompt the same way: pass on the step and wait.